# How to Bound an Unattended Claude Code Run

An unattended Claude Code job uses print mode (`claude -p`), which runs a query and exits. These steps limit its length and cost and give it backup models.

1. **Cap the turns.** Agentic turns are unlimited by default. Add `--max-turns 3`, or another number; the flag works in print mode only. If you use `--input-format stream-json`, a message that is still queued when the limit ends a turn remains in the queue and begins a new turn with its own limit.

2. **Cap the spend.** `--max-budget-usd 5.00`, also print mode only, stops the run once estimated spend on API calls reaches that amount, with subagent spend counted. The check uses Claude Code's client-side cost estimate, which can differ from your bill. Spend can also pass the cap, so choose a number with headroom.

3. **Expect subagents to be cut off.** After the cap is reached, an attempt to spawn another subagent fails with `Budget limit reached`, and background subagents that are still running are stopped. These enforcement behaviors need v2.1.217 or later. When you return with `--continue` or `--resume`, totals restored from earlier runs are excluded from the cap.

4. **Name backup models.** `--fallback-model` takes a comma-separated list, tried in order, for when the primary model is overloaded or not available, such as a retired model. The `fallbackModel` setting keeps a chain across sessions, and the flag overrides that setting.

```bash
claude -p "Check for type errors" \
  --max-turns 3 \
  --max-budget-usd 5.00 \
  --fallback-model sonnet,haiku
```